**What does the bare `/v1/memory_stores` URL support, with no ID after it?**

It supports two operations, chosen by HTTP method. A memory store in Claude Managed Agents is workspace-scoped persistent memory, and this URL is the collection of those stores.

- `POST /v1/memory_stores` is CreateMemoryStore. It makes a store from `name`, `description` and `metadata`.
- `GET /v1/memory_stores` is ListMemoryStores. It lists stores and accepts `include_archived`, `created_at_gte` and `created_at_lte`.

Both are beta endpoints that need `anthropic-beta: agent-memory-2026-07-22`, along with the `anthropic-version` header and an API key. Leave `managed-agents-2026-04-01` off these requests, because sending both beta headers returns a 400. Operations on one particular store add its ID to the path.